Late on a deadline night, a graduate student named Wei finds that his Mac will not save another file. He added the MSApps Mac Agent Hygiene plugin from the Claude marketplace earlier, but he cannot remember how to ask it for help.

Ordinary wording is what the plugin's mac-agent-hygiene skill is described around. The skill is meant to be used when the user makes requests such as these:

- "clean up the Mac"
- "the disk is full"
- "free disk space"
- "why is my Mac full"
- "stale worktrees"
- "remove old worktrees"
- "install the hygiene agent"

Wei's complaint matches "the disk is full" directly, and "why is my Mac full" fits if he wants to ask about the cause. The phrases cover general cleanup, old git worktrees and installation. The plugin plans first and applies on confirm.